An AV technician looks after conference room systems for a group of companies, each set up as a Zoom sub account. He wants one app that can set up new rooms, adjust their settings and change their software version.

That work maps to `room:master`, a classic Zoom OAuth scope, which is a named permission an app requests. The Zoom plugin's classic scopes reference in anthropics/knowledge-work-plugins describes it as "View and manage sub account's Zoom Rooms information". Its associated APIs include:

- Add a Zoom Room, List Zoom Rooms and Delete a Zoom Room
- Get Zoom Room settings and Update Zoom Room settings
- Get Zoom Room account settings and Update Zoom Room account settings
- Use Zoom Room controls
- Change Zoom Rooms app version
- Config Zoom Room Controller Apps
- Get Zoom Rooms virtual controller URL